"Access trusted knowledge" is the tagline that Stack Exchange, Inc.'s plugin carries in the Claude marketplace. Someone browsing the marketplace's Reference docs category would find it filed there. The plugin's name is Stack Internal, and its listing sits at https://claude.com/marketplace/plugins/stack-internal with Stack Exchange, Inc. shown in the "Made by" field.